audit-website is one of the items included in the Beehiiv plugin in the Claude marketplace. It runs an audit of a beehiiv website that is both read-only and scored. The audit checks six areas: broken or disabled internal links, missing SEO fields, navigation, redirect chains, image alt text and AI crawler visibility. Because it is read-only, it examines the website without changing it.